The `cma-server` label appears as `metadata.user_id` in the request body of some model calls from self-hosted Claude Managed Agents. All servers use this same value, so the label alone says nothing about your deployment, users, or sessions. On calls that reach Anthropic, it lets Anthropic count usage of self-hosted Managed Agents, including when a proxy has removed the `User-Agent` header. On calls where the server sends the field, `inference.metadata.user_id` substitutes an identifier of your choice.